Keeping a generated video free of captions drawn by the video model is a standing rule in the QuickDesign skill for Claude (anthropics/claude-plugins-community repository). Its auto-subtitle reference says that subtitles Seedance derives from a prompt do not match the audio, so captions belong in post-production with `quickdesign video subtitle`, which runs speech recognition on the real audio. To stop Seedance from burning in its own text, Claude adds one sentence to each Seedance prompt, as the skill's `no-music-no-subtitles.md` rule requires: `No subtitles, no captions, no on-screen text overlays`.